TrueGradient Planning Analysis, a plugin in the Claude plugin marketplace, includes five skills. Their names are `truegradient-forecast-accuracy`, `truegradient-forecast-change`, `truegradient-forecast-lookup`, `truegradient-forecast-risk` and `truegradient-supply-inventory`. The first four deal with forecasts: measuring accuracy, comparing forecast families, looking up values and ranking risk. The fifth answers supply and inventory questions.